The names `client.beta.agents` and `client.beta.sessions` look the same in the Anthropic SDKs for Python, TypeScript and Ruby. They are namespaces for Claude Managed Agents, which these SDKs support in beta: one is for agents and the other is for sessions.

```
client.beta.agents
client.beta.sessions
```

The spelling is not universal across Anthropic's SDKs. The Go SDK, for example, writes the agents one as `client.Beta.Agents`.